A developer of a code-review service has written a dispatcher by hand. It watches for the agent's requests to run the test suite, looks up the matching Python function, posts the output back, and reopens the connection when it drops. Every new function adds more plumbing.

The Anthropic Python SDK does this work for Claude Managed Agents through the session tool runner, `client.beta.sessions.events.tool_runner`. It handles custom tools, which are tools declared on the agent and executed in the developer's own code. The runner executes the custom tool calls that are allowed, sends their results to the session, and reconnects.

```python
client = AsyncAnthropic()
runner = client.beta.sessions.events.tool_runner(session.id, tools=[run_tests], max_idle=None)
```

Here `run_tests` is an async function decorated with `@beta_async_tool`, and `runner.until_done()` drives the runner. Confirmations and the display of agent messages remain the job of the service's own event loop.